**PHP v1 took away dual credentials. What happens to our gateway setup?**

*Calls go through a gateway that wants its own token, and the Claude API behind it wants our key.*

You can still deliver both, though only one goes through the constructor. In v1 of the Anthropic PHP SDK, passing `apiKey` and `authToken` together throws `\InvalidArgumentException`. Give the gateway's token to the client as `authToken`, then add a middleware that sets the `X-Api-Key` header to your key. That middleware should make no `withoutHeader` call.

The remaining change belongs to the gateway. The Claude API expects a single credential on each request, so the gateway must remove its `Authorization` header before forwarding the request, leaving `X-Api-Key` in place.